`system`, the top-level field of a Claude API request, should stay the same on every request to a model with preserved thinking. Middleware breaks that when it lifts a message like this one out of `messages` and merges it into the field:

```json
{
  "role": "system",
  "content": "Plan mode is off. You can edit files."
}
```

The move makes the thinking already in the conversation invalid. A library, proxy or gateway should leave such a message in place.